**Decision guide: which TikTok Ads Optimizer skill fits the question?**

The TikTok Ads Optimizer - Automations.app plugin in the Claude marketplace on claude.com divides its work among named, read-only agent skills. This guide matches three common starting points to the skill whose listed description covers them.

**If the cause of weak results is unknown, choose `tiktok-ads-account-audit`.** Its job, as the marketplace listing states it, is to audit TikTok campaign performance and isolate bottlenecks. A bottleneck here can be one of measurement, delivery, creative or conversion, so this skill suits an advertiser who cannot yet say which of the four is at fault.

**If the question is about money, choose `tiktok-ads-auction-budget`.** This skill looks at four things before it proposes any budget change:

- spend pacing, the rate at which a budget is being used
- bids
- learning status
- marginal cost, the cost of the next additional result

The order matters in the listing's description: the review comes first and the proposal follows it.

**If the campaigns sell from a catalog or a shop, choose `tiktok-ads-catalog-commerce`.** It audits TikTok web/app Catalog Ads and also TikTok Shop campaigns, with the condition that the Shop campaigns are eligible ones. The listing says that it does so "without conflating workflows", so the catalog workflow and the Shop workflow are kept distinct.

Two of these three skills are described as audits, and they differ in scope. The account audit covers campaign performance in general, while the catalog and commerce audit is specific to Catalog Ads and eligible TikTok Shop campaigns.